**Our backend is split between Java and Go. Did Anthropic's SDKs for those languages mature on the same schedule?**

They started together and then diverged. Anthropic released both as new official SDKs for the Claude API on December 17, 2024, each in alpha. The Java SDK moved first, going from alpha to beta on January 31, 2025.

The gap continued after that. On March 31, 2025, the Java SDK reached its first stable release, while the Go SDK moved from alpha to beta. The Go SDK's first stable release followed on May 22, 2025. The repositories are `anthropics/anthropic-sdk-java` and `anthropics/anthropic-sdk-go` on GitHub.